**Returning a tree without `next` in a Claude Code mod**

A `ui.render` hook that returns its own element tree and doesn't call `next` replaces Claude Code's drawing at that render site. The JavaScript hook below targets `Spinner`, the line that animates while Claude works, and reads a `calls` variable counted by another hook. Its line shows and Claude Code's spinner doesn't. The `AskUserQuestion` dialog is an exception that a hook can't replace.

```javascript
on('ui.render', { component: 'Spinner' }, async ($, e) => {
  const { Text } = $.ui.resolve(e)
  return Text({ children: ['Claude has made ' + calls + ' tool calls'] })
})
```